**We already segment our network, so a hacked build server is contained. Is anything more needed?**

Yes. In "Preparing your security program for AI-accelerated offense," Anthropic treats network segmentation as a backstop: it can still reduce blast radius (how far a compromise spreads) and noise, but the main control is isolating services by identity. The goal is that a compromised build server cannot query production databases and a compromised laptop cannot reach build infrastructure. Enforcement happens at the receiving end. Every workload should carry its own cryptographic identity, and each service should accept connections only from the specific callers that its policy names.